Right after asking Claude Code a long question, Brandon pushed the conversation aside before the first answer had finished. The session later stopped. When he tries to get back in, Claude Code answers with `This session has no saved transcript`.

The message is deliberate and dates from Claude Code v2.1.211. That release began refusing to attach to a stopped session that was backgrounded from another conversation before its first response finished. Previously, the attach silently started a blank conversation under the same session ID, which could look like the original with its contents missing. In v2.1.211, opening the same row from agent view, the research-preview list of background sessions opened with `claude agents`, showed the refusal in the footer. The condition is specific: the session is stopped, and it was backgrounded before that first response completed.